**Can I put a customer-managed key on the workspace first and check it afterwards?**

*Scripting CMEK setup for our Anthropic organization in Python.*

Validate before you attach. The Admin API order for a customer-managed encryption key (CMEK) is register, validate, attach, and every step lives under `client.beta.organization`:

```python
key = client.beta.organization.external_keys.create(
    display_name="prod-key", geo="us",
    provider_config={"type": "aws", "kms_arn": "arn:aws:kms:..."},
)
client.beta.organization.external_keys.validate(key.id)
client.beta.organization.workspaces.update("wrkspc_...", external_key_id=key.id)
```

The first two calls belong to `external_keys`. The third is an update to the workspace, which receives the key's ID as `external_key_id`. Claude Platform on AWS is different in two ways: it uses a different client, and the validate step does not exist there.